A logistics company runs an agent whose conversations grow long over a shift, and Tomás, the developer on call, wants to know what help each model offers for managing everything that piles up in them.

He can look this up in the Anthropic Terraform provider, whose `anthropic_models` data source lists models along with their capabilities. The object `items.capabilities.context_management` describes context management support and the strategies available. It has four read-only attributes:

```text
items.capabilities.context_management.supported
items.capabilities.context_management.clear_thinking_20251015
items.capabilities.context_management.clear_tool_uses_20250919
items.capabilities.context_management.compact_20260112
```

The first, `supported`, is a Boolean for the capability itself. The other three are nested attributes, one per strategy, and each says whether that strategy is supported. Tomás copies the names with their numeric suffixes intact, since those are part of the identifiers: `clear_thinking_20251015`, `clear_tool_uses_20250919` and `compact_20260112`. He reads these values and cannot set them.